**Should I write my own validation to be sure every Claude request in our Rust codebase has its mandatory parameters before it goes out?**

The compiler handles that check. In the Anthropic Rust SDK (in beta), a request is assembled with `MessageCreateParams::builder()`, which has one method for each request parameter, such as `.model()`, `.max_tokens()`, `.messages()` and `.system()`. The chain ends with `.build()`. When a required parameter is left out, the code doesn't compile, so the omission surfaces during the build and not in a running service.

```rust
let params = MessageCreateParams::builder()
    .model(Model::ClaudeOpus5_6)
    .max_tokens(1024)
    .messages([MessageParam::user("Summarize this changelog.")])
    .system("Be brief.")
    .build();
let message = client.messages().create(params).await?;
```